**When a proxy answers a Claude Code runner's poll with its own page**

An intercepting proxy that replies with its own page hands a self-hosted runner something unparseable. Live sessions continue, and the runner tries again in a second or two. Lost requests, and requests that exceed their 10-second allowance, are treated the same way. Repeated failures double the wait each time to a ceiling of 20 seconds, though the wait shrinks when the lease, the runner's hold on a session, nears expiry. This is the poll retry behavior of runners in Claude Code self-hosted environments, available in public beta to Team and Enterprise organizations.